An idle session doesn't always signal a finished turn in Claude Managed Agents (beta). While a background tool still owes its result, the call waits on the client, and an async tools program must continue through the event stream. The sign of that state is a `session.status_idle` event whose `event.stop_reason.type` is `"requires_action"`. A different stop reason, such as `end_turn`, ends the loop, and so does `session.status_terminated`. In Python:

```python
for event in stream:
    if event.type == "session.status_terminated":
        break
    if event.type == "session.status_idle" and event.stop_reason.type != "requires_action":
        break
```